**My Claude Managed Agent already declares the GitHub MCP server. What does session creation look like for editing a repo and opening PRs? One GitHub token covers everything, right?**

There are two separate credentials. The `authorization_token` on the `github_repository` resource is the repo clone token, a GitHub Personal Access Token used for git access. MCP authentication comes from a vault holding the GitHub MCP OAuth credential, attached through `vault_ids`. Supply both when you create the session, as in this TypeScript call:

```ts
const session = await client.beta.sessions.create({
  agent: agent.id,
  environment_id: envId,
  vault_ids: [vaultId],
  resources: [
    {
      type: 'github_repository',
      url: 'https://github.com/owner/repo',
      authorization_token: process.env.GITHUB_TOKEN,
      checkout: { type: 'branch', name: 'main' },
    },
  ],
});
```

Pushes use the token, while the MCP `create_pull_request` tool authenticates via the vault.